Approving or declining a payment that is waiting for approval takes place in Melio, and a user working with Claude can open those pending approvals there. Choosing the way each vendor receives payments is another task available through the same connection. Both features are part of Melio, the Claude marketplace plugin that links Claude to a Melio account.